**Worked example: saving one raw video frame with the Zoom Meeting SDK for Linux**

The Zoom plugin for Claude describes the Linux Meeting SDK as a native C++ SDK for UI-less meeting bots, server-side automation and raw media access, the last meaning the capture and sending of audio and video streams. This example covers video capture.

The code includes `rawdata/rawdata_renderer_interface.h` and `rawdata/zoom_rawdata_api.h`, then defines a class implementing `IZoomSDKRendererDelegate`:

```cpp
class ZoomSDKRenderer : public IZoomSDKRendererDelegate {
public:
    void onRawDataFrameReceived(YUVRawDataI420* data) override {
        int width = data->GetStreamWidth();
        int height = data->GetStreamHeight();
        outputFile.write(data->GetYBuffer(), width * height);
        outputFile.write(data->GetUBuffer(), (width / 2) * (height / 2));
        outputFile.write(data->GetVBuffer(), (width / 2) * (height / 2));
    }
    void onRawDataStatusChanged(RawDataStatus status) override {}
    void onRendererBeDestroyed() override {}
};
```

According to the plugin's guide, each frame arrives in YUV420 (I420) format as contiguous planar data with no strides. A frame has three planes. The Y plane holds width × height bytes, and the U and V planes hold (width/2) × (height/2) bytes each.

Suppose, for arithmetic only, that `GetStreamWidth()` returns 640 and `GetStreamHeight()` returns 360. The Y write is 640 × 360 = 230,400 bytes. The U write is 320 × 180 = 57,600 bytes, and the V write is the same. The frame adds 345,600 bytes to the file.

The subscription itself is made after the application has joined the meeting. It calls `createRenderer(&videoHelper, videoSource)`, chooses a resolution with a call such as `setRawDataResolution(ZoomSDKResolution_720P)`, and calls `subscribe(userID, RAW_DATA_TYPE_VIDEO)`.